**The UI in my MCP App is going to run its own OAuth sign-in. Is there anything I need to configure for that in Claude?**

Set `ui.domain` for Claude. An MCP App is interactive UI that your MCP server provides, and a host that supports MCP Apps renders its HTML in a sandboxed frame. Setting `ui.domain` lets conversations share one sandbox origin, and a UI that runs its own OAuth flow needs that shared origin.

Keep this apart from securing the MCP server itself. If you're building on the quickstart server, it still needs authentication added before you host it for other people, because as written anyone who can reach it can call its tools.